**Q: How do I check whether our plugin repo is syncing to Claude, and force a refresh?**

Open **Marketplaces** in **Organization settings** (https://claude.ai/admin-settings/skills?tab=marketplaces). Depending on your layout, it's a tab of **Plugins & skills** or a page of its own. It lists the repositories and catalogs that your Claude Team or Enterprise organization's plugins come from, and gives the sync status of each one. Three actions live there: re-sync a marketplace, turn on automatic sync, and remove a source. For your refresh, find the repository in the list and re-sync it. Owners and Primary Owners manage these settings, as do Enterprise members whose custom role includes managing the organization's libraries.